**Q: Workspace is in us-west-2. That pins Claude Desktop inference to the US, yes?**

It doesn't. For a Claude Platform on AWS workspace, the AWS region determines only the address that Claude Desktop on 3P sends its requests to. It says nothing about where inference, the model's processing of the request, takes place. That is controlled by a separate workspace setting, the default inference geography. To keep inference in the United States on Claude 4.6 and later models, do two things in the workspace: set the default inference geography to `us`, and allow only `us`. If your requirement is instead that AWS be the sole data processor, use Amazon Bedrock as the provider.